**The retry's response starts with a `fallback` block I didn't expect. Where does this content go in my history?**

That block is normal. With Resumable Messages on the Claude API (beta, header `resumption-2026-10-08`), when you retry a refused turn on another model and `messages` ends in all the turn's complete blocks, the new model takes over and its response opens with a `fallback` block. Add that response's `content` to the same `assistant` message that holds the turn's earlier blocks, rather than opening a new one. The block that was unfinished at the refusal is never shown to the new model, so remove it from your display. On later requests, send every complete block back as you received it and keep the beta header.